During cleanup of a bulk product-description agent, a developer sees that one session stopped only because it hit its spending cap, midway through rewriting the wrong catalog. She worries that a colleague will add funds next week without knowing. The worry is justified: on a self-hosted Claude Managed Agents server, a session that is at its budget can pick its turn back up when anyone raises or removes that budget.

If the turn must never continue, archiving is the safeguard, and it doesn't require pausing the agent again. She should copy the session's files first and archive second, because an archive can't be reversed and the session can lose `/workspace`. Such a session shows `budget_reached` as the `stop_reason.type` of its newest `session.status_idle` event.